Installation or GPU trouble points to `references/environment_setup.md`, and debugging points to `references/troubleshooting.md`. Those two pointers are the last of five usage steps given by the scvi-tools skill, the deep learning single-cell skill of Anthropic's Bio-Research plugin. The three steps ahead of them cover the main path: pick the right workflow using the model and workflow tables, read the reference file that matches it for steps and code, and rely on the `scripts/` folder instead of rewriting common code.